The `base64` image source carries a picture's bytes inside a Claude API request as base64-encoded text. In the TypeScript SDK, a local file is read with `fs.readFileSync` and converted with `.toString("base64")`. The resulting string goes in `data`, and `media_type` names the format, which is `"image/png"` for the PNG file here.

```typescript
import fs from "fs";

const imageData = fs.readFileSync("image.png").toString("base64");

const response = await client.messages.create({
  model: "claude-opus-5-6",
  max_tokens: 16000,
  messages: [
    {
      role: "user",
      content: [
        {
          type: "image",
          source: { type: "base64", media_type: "image/png", data: imageData },
        },
        { type: "text", text: "What's in this image?" },
      ],
    },
  ],
});
```